Asset Balances, Historical Balance Format and Asset Balances V2 are three TRES Finance reports that share one checklist in the tres-report-analyzer playbook for Claude Code. Their pivot tabs supply total portfolio fiat value and the top 10 holdings. From raw_data, Claude reports negative balances, unverified tokens (Is Verified = False), entries with missing prices (fiat value 0 but token amount above 0), Reconciled versus Not Reconciled counts, and total unrealized gains or losses. Zero-balance entries with non-zero cost basis are fully disposed assets still showing in the ledger.